Picking one model, one effort level and one thinking setting for a Claude API workload yields what the measured latency search calls a configuration. Turning on several changes at once yields a combination. Running a group of configurations interleaved across identical tasks makes a pass, a word interchangeable with run. When the tasks covered are the entire eval apart from those set aside, that pass earns the name full pass.